The Mixpanel connector, which brings Mixpanel data into Claude, has six tools for tags, issues and Lexicon. Their names are Create-Tag, Rename-Tag, Delete-Tag, Get-Issues, Dismiss-Issues and Get-Lexicon-URL. Its Claude marketplace listing names managing Lexicon metadata and resolving data quality issues among the things users can do with the connector.